**Beginner here. People tell me Claude has a thinking option, but I'm using the `openai` Python package. Is it out of reach?**

It's available. The OpenAI SDK has no `thinking` parameter of its own, so with Claude's OpenAI SDK compatibility layer you add it to the request body through `extra_body`. This Python example turns thinking on for Claude Sonnet 4.6:

```python
import os

from openai import OpenAI

client = OpenAI(
    api_key=os.environ.get("ANTHROPIC_API_KEY"),
    base_url="https://api.anthropic.com/v1/",
)

response = client.chat.completions.create(
    model="claude-sonnet-4-6",
    messages=[{"role": "user", "content": "Plan a three-step database migration."}],
    extra_body={"thinking": {"type": "enabled", "budget_tokens": 2000}},
)
```

The budget must be at least 1,024 and less than `max_tokens` or `max_completion_tokens`, whichever you set. Claude 5 and later models and Claude Mythos Preview think by default, so skip `extra_body` thinking there. The response won't contain the thinking itself.